Dev is a QA engineer on a team that shares one Claude Code configuration through its repository. He has drafted a new permission rule and wants to live with it for a few days before proposing it. His current habit is to edit the team's file and remember not to commit the change.

Claude Code has a file for this: the project local settings file, `.claude/settings.local.json`, inside the project folder. It applies only to him and only in that one project, so neither his other projects nor his teammates are affected. Its purposes are personal overrides for a single project and testing settings before sharing them.

Dev puts the draft rule there. Once satisfied, he moves it into the shared `.claude/settings.json` and commits that. If he creates the local file by hand, he adds it to `.gitignore` himself.